Cmd+/ (Ctrl+/ on Windows) opens the keyboard shortcut list in Claude Docs when focus is anywhere inside a doc. It works while you're typing and in a doc you can only view. When focus isn't in a text box, ? on its own opens the list too. One exception covers keyboards where / is typed with Shift+7, such as German, Italian, and Nordic layouts: there, Cmd+/ or Ctrl+/ is the numbered list shortcut, so press Escape to leave the text and then press ?.